**Q: On one turn I want to switch Claude's persona with a system message and lower the effort at the same moment. Any catch in putting the two messages back to back?**

There's one catch. The effort change uses per-message effort, a beta on select Claude models that needs the `mid-conversation-output-config-2026-07-01` header, and its message has empty `content`:

```json
{"role": "system", "content": [], "output_config": {"effort": "low"}}
```

Your persona message is a `system` message that does have content. When an effort-only message is adjacent to such a message, the placement rules for mid-conversation system messages govern both of them, not just the one with text. Check the position of the pair against those rules, and keep the effort message in place on later requests.